An e-bike rental firm moves its TypeScript damage-report classifier from the direct Claude API client to `AnthropicVertex`, copying the old login options across unchanged. Construction code that looked harmless now ends in an `AnthropicError`.

In the v1 TypeScript SDKs for API version `2026-10-21`, a cloud platform client takes only its own platform's credentials. The AWS, Bedrock, and Foundry clients and `AnthropicVertex` throw an `AnthropicError` when handed a credential option that they don't authenticate with. `AnthropicGoogleCloud` already worked that way before v1.

The fix is to remove the options left over from the other client. The doc comment on each platform client's constructor lists the options that it rejects, so the developer checks that list for `AnthropicVertex` and repeats the check for any other platform client in the project.